Have your eligibility work finished, and any required records in hand, before you flag a customer for zero data retention (ZDR) on Claude Platform. Anthropic reads the flag as your word that eligibility was established as your terms demand. If the terms require you to keep records, it also means that the records exist with you and might be audited by Anthropic. The action that makes this statement is marking the customer as eligible through `policy_attestations` on their user profile (beta `platform-efs-attestation-2026-11-05`).